**Where to look when a plugin scan produced no assessment**

If a Claude Enterprise plugin's scan could not report a result, the explanation sits in the field that otherwise holds the scan's main concern. The Plugins API marks such a scan `errored` in `content_scan.status` and uses `content_scan.reason` to say why no `assessment` exists. Code that treats every reason as a finding would mislabel these plugins, so check `status` first. A reason describes a concern only alongside `warn` or `fail`; for `pass`, `unknown`, or a running scan, expect `null` in `content_scan.reason`.